Whether Claude Code cloud sessions, cloud scheduled tasks, and Remote Control remain on after a HIPAA change depends on their earlier state. Each must have been both turned on and available to members, and Remote Control also goes off whenever cloud sessions do not stay on. Unified Claude, the combined chat and Cowork experience, begins in the off state. These rules apply to a Claude Enterprise organization going from the chat-only configuration to the unified HIPAA configuration.